Halfway through a week-long chat, a construction site assistant has to replace an earlier message holding a superseded floor plan. The next request to Claude Sonnet 5.6 fails with a "bound to a different conversation" 400 error. By default the API checks that nothing before a returned thinking block has changed.

For an edit that can't be avoided, a beta setting lets the conversation continue. Send the `thinking-binding-controls-2026-08-01` beta header and add this to the request:

```json
"thinking": {
  "type": "adaptive",
  "block_binding": { "prefix_mismatch_behavior": "drop_block" }
}
```

The API then drops the thinking blocks that fail the check. Keep the header and the setting on requests until that conversation ends. The field is `prefixMismatchBehavior` in Java and PHP, and `PrefixMismatchBehavior` in C# and Go.

Dropping blocks can raise output tokens, so `"drop_block"` is a stopgap. The lasting fix is an append-only conversation.